# Decision guide: which activity type shows an organization-level change?

The Claude Compliance API endpoint `GET /v1/compliance/activities` accepts an `activity_types[]` filter, which cannot be combined with `exclude_activity_types[]`. Changes to an organization's configuration are spread over several types, so the right filter depends on what changed.

| What changed | Activity type | Detail it carries |
|---|---|---|
| "Let Claude work across apps" was turned on | `org_work_across_apps_enabled` | `previous_value`, `current_value` (optional, boolean or null) |
| "Let Claude work across apps" was turned off | `org_work_across_apps_disabled` | The same two fields |
| Billing or shipping address | `organization_address_updated` | Four flags for the parts that changed |
| Custom icon uploaded or replaced | `organization_icon_updated` | No icon-specific fields |
| Custom icon deleted | `organization_icon_deleted` | No icon-specific fields |
| Workspace Policy | `org_workspace_policy_updated` | The policy after the update |
| Organization settings | `claude_organization_settings_updated` | An `updates` array |

To follow the work-across-apps setting or the icon in full, request both types of the pair, since each records only one direction of change.

For addresses, a single type covers billing and shipping. Tell them apart with `billing_address_updated`, `billing_name_updated`, `shipping_address_updated` and `shipping_name_updated`, each an optional boolean or null.

Workspace Policy activities describe the updated rules in `external_key`, `human_review`, `safeguards_storage` and `transcripts_storage`. Expect one of these only when the organization is enabled for it.

The broadest type is `claude_organization_settings_updated` (object `ClaudeOrganizationSettingsUpdated`). Its `updates` array holds typed entries drawn from 190 possible kinds, among them `name`, `capabilities` and `redact_content`, the organization's content-redaction setting. After filtering for this activity, inspect the `type` of each entry to find the setting of interest.